**Q: I customized auto mode in Claude Code and want to undo it. If I reset, every custom rule is wiped no matter where it came from, right?**

Not every rule. `claude auto-mode reset` restores the default auto mode configuration by removing the `autoMode` section from your user settings file. Rules that come from managed settings or from the `--settings` flag still apply after the reset.

The command asks for confirmation before it writes to the file. Pass `-y` or `--yes` to skip that prompt:

```bash
claude auto-mode reset
claude auto-mode reset --yes
```

You need Claude Code v2.1.212 or later for this command. Afterward, `claude auto-mode config` shows the classifier rules with your settings applied.